**Q: I'm new to this. After IT pushes our LLM gateway settings to my laptop, should Claude Code still ask me to log in?**

Normally it shouldn't. Once the gateway configuration has reached your machine, running `claude` starts a session without showing the login screen.

The exception is company sign-in, where an administrator lets developers sign in to the gateway with their company accounts instead of a gateway key (Claude Code v2.1.347 or later). In that setup you see the **Sign in to your organization's gateway** screen during first-run setup, or when you run `/login`, and that screen is expected. Any other login screen is a reason to check that the settings file or variables actually arrived.